**`xcode-select --install` as the fix for missing git in Claude Code**

`xcode-select --install` is the command that resolves the Claude Code error `git is not installed on this Mac`. Run it in Terminal:

```text
xcode-select --install
```

The command starts an installation, and you need to complete that installation before going further. Once it has finished, return to Claude Code and retry whatever you were doing when the error came up.